**How to move a GitHub Actions job from an API key to Workload Identity Federation**

Workload Identity Federation (WIF) lets CI jobs, servers, and clusters reach the Claude API with short-lived tokens. It relies on an identity provider, a service that issues the workload a signed token (often called an OIDC token) stating what the workload is. GitHub Actions issues these tokens, as do AWS, Google Cloud, and Kubernetes. The steps below assume a job that currently authenticates through the `ANTHROPIC_API_KEY` environment variable.

1. **Have an organization admin set up WIF.** The setup takes place in the Claude Console. The admin follows the guide written for the identity provider in use, which in this case is the GitHub Actions guide.

2. **Look for credentials passed in code.** A credential that your code hands to the Claude SDK ranks ahead of `ANTHROPIC_API_KEY`. If the job passes a key that way, removing the environment variable alone leaves that key in use.

3. **Unset the variable everywhere the code runs.** As long as `ANTHROPIC_API_KEY` is set, the SDK and the `ant` CLI use it and never look for WIF or for a CLI sign-in. A finished WIF setup therefore goes unused until the variable is gone.

   ```bash
   unset ANTHROPIC_API_KEY
   ```

   This command clears only the current shell, so also remove the variable from each place that sets it.

4. **Check the result.** Ask the `ant` CLI which credential it now uses:

   ```bash
   ant auth status
   ```